**Q: In Claude's Compliance API activity feed, do changes to web search, geolocation, public projects or content redaction come through as strings like "on" and "off"?**

No, they come through as booleans. In the feed from `GET /v1/compliance/activities`, these changes appear in the `updates` array of a `claude_organization_settings_updated` activity, under four update types:

- `redact_content` for content redaction
- `public_projects_enabled` for public projects
- `web_search_enabled` for web search
- `geolocation_enabled` for geolocation

All four are on/off settings. Their `current_value` (after the change) and `previous_value` (before the change) are optional booleans that may also be null. Turning web search off could look like this entry:

```json
{"type": "web_search_enabled", "current_value": false, "previous_value": true}
```